Last night's automated cleanup seems to have gone wrong, and Oskar, the on-call developer, wants to see what happened. The cleanup runs as a cloud scheduled task, which is a Claude Code run hosted in the cloud, so he needs its history and then one particular log.

Two actions of the Claude Code `RemoteTrigger` tool cover this, used in order. `list_runs` takes the task's `trigger_id` and lists its recent runs. `get_run_log` then reads the log of one run, identified by a `session_id` taken from the `list_runs` result:

```json
{ "action": "get_run_log", "session_id": "<from a list_runs result>" }
```

If either result is long, `cursor` pages through it. Both actions require Claude Code v2.1.227 or later, and the tool is available only in a session authenticated with a claude.ai account on a plan with cloud scheduled tasks enabled.